**Q: I heard the built-in Auto mode check in Claude Desktop on 3P is going away. If we set `autoModeClassifierModel`, we get to keep it, right?**

No. Claude Code's built-in safety check, the one that reviews Auto mode actions when your provider doesn't, ends for all organizations, and naming a model doesn't bring it back once it has ended. From that point, Claude Desktop 19.9903.1 or later gives `autoModeClassifierModel` no effect. Claude Desktop then sends the review request to your model provider, including on a gateway where server-side Auto mode checks are off. Plan to delete `autoModeClassifierModel` from your configuration when both conditions are met: the built-in safety check has ended, and you have updated every device.